A QA tester, Ingrid, has been given the address of a service that issues sign-in tokens for her company's live browsing support tool. She has to write test requests and needs the exact fields to send and the shape of the reply.

The Zoom Cobrowse token endpoint shown in the zoom-cobrowse-sdk skill (partner-built Zoom plugin, anthropics/knowledge-work-plugins) takes a POST with a JSON body of three fields: `role`, `userId` and `userName`. The `role` value is 1 for a customer and 2 for an agent. The reply is a JSON object whose `token` field holds the JWT.

```javascript
// POST https://YOUR_TOKEN_SERVICE_BASE_URL
{
  "role": 1,           // 1 = customer, 2 = agent
  "userId": "user123",
  "userName": "John Doe"
}

// Response
{
  "token": "eyJhbGciOiJIUzI1NiIs..."
}
```

Since both roles require a JWT, Ingrid should test the endpoint once with each `role` value.